**My replay against Claude Opus 5.5 shows zero dropped thinking blocks. Can I trust that, or might the check simply be off?**

Prove that it is on first. Preserved thinking on the Claude API validates each replayed `thinking` block against the conversation that produced it. The migration workflow's `drop_block_probe.py` has a `--self-test` option, a three-request proof that this check is running. It exits non-zero when the check is not running, which would make your clean result meaningless. After it passes, use the probe for its main purpose: it replays a captured conversation with the preserved-thinking controls turned on and records what the API dropped and why, both per turn and per conversation. The probe's live modes need credentials, which it never prints.